A developer looking for the declaration of a Custom UI event interface in the Zoom Windows Meeting SDK has four header files to choose from. Open `customized_share_render.h` for `ICustomizedShareRenderEvent`, `customized_immersive_container.h` for `ICustomizedImmersiveContainerEvent`, `customized_video_container.h` for `ICustomizedVideoContainerEvent`, and `customized_ui_mgr.h` for `ICustomizedUIMgrEvent`. The Zoom plugin's Virtual Method Implementation Guide places all four headers in the SDK's `customized_ui/` folder, whose path is `SDK/x64/h/customized_ui/`.